The background reviewer in Claude Science, Anthropic's agentic research app, is a separate agent that reads each session's transcript while the primary agent works. It flags any claim it cannot trace to evidence. Its findings appear inline at the suspect sentence, and the agent fixes them before finishing. The reviewer runs every session by default, and it can also be triggered manually at any point.